**The `409` response during pagination of the RBAC Group list**

`409` from `GET /v1/organizations/claude_code/managed_settings/rbac_groups` means that the precedence order of the RBAC Groups changed between pages. The endpoint returns groups with Claude Code managed settings from highest precedence downward, across several pages when needed. After a `409`, the client has to list again from the first page instead of continuing where it stopped. This applies to the Claude Code Managed Settings API, which is in beta for Claude Enterprise organizations only.